**Version reference: three Claude Code behaviors that changed across v2.1 releases**

Error text and blocking behavior in Claude Code depend on the installed version. These three areas changed.

**Dialog commands in background sessions.** A background session has no interactive terminal of its own. The affected commands are `/install-github-app`, the `/mcp` settings list, and the authentication actions in the MCP server menu.

| Versions | Behavior in a background session |
| :- | :- |
| Before v2.1.208 | The commands opened their dialog inside the session. |
| v2.1.208 through v2.1.212 | They were refused even with a terminal attached, with text such as `Can't open MCP settings in a background session`. Run them from a regular `claude` session, or upgrade. |
| v2.1.213 through v2.1.215 | They worked while a terminal was attached; the refusal said to attach and run the command again. |
| v2.1.216 onward | A refused `/install-github-app` or `/mcp` settings list also places the session under **Needs input** in agent view, where you can find it, attach and rerun the command. Earlier versions didn't list it there. |

**Symlinks in worktree-isolated sessions.** The worktree-isolation guard keeps writes from an isolated session out of the shared checkout. Before v2.1.217, it compared how paths were spelled and didn't resolve symlinks, so a write sent through a symlink could end up in the shared checkout.

**Rate limiting of the WebFetch domain safety check.** WebFetch checks a hostname against Anthropic's blocklist before fetching. Before v2.1.285, a rate-limited check showed the `Unable to verify` message. Before v2.1.286, the rate-limit message called the check `temporarily rate-limited` and advised a retry after about a minute.